`.claude/commands/review-issue.md` is a file in the anthropics/claude-cookbooks GitHub repository that defines a command for Claude. The description line in its frontmatter (the metadata block at the top of the file) reads:

```
description: Review and respond to a GitHub issue
```

The command accepts one input, `$ARGUMENTS`, which holds the number of the issue to review. Given that number, Claude's task is to review the specified GitHub issue and help draft an appropriate response based on the repository's community guidelines.